The captured content error in the Compliance API is a 503 meaning that a local session's transcript cannot be returned right now:

```text
Captured content is temporarily unavailable. Try again shortly.
```

Usually it passes. In an organization that uses customer-managed encryption keys, however, `GET /v1/compliance/apps/sessions/local/{session_id}/messages` also returns it for every page holding content that the key cannot decrypt. Examples are a key that was disabled, revoked or destroyed, or one that cannot be reached. The error then lasts for as long as the key is unusable.